**Code review question: what does the server enforce?**

*Reviewing a teammate's PHP classes for Claude structured outputs. They're full of `#[Constrained(...)]` attributes. I want the short list of arguments the API itself holds Claude to.*

Five arguments of the PHP SDK's `#[Constrained]` attribute travel in the schema and are API-enforced: `description`, `format`, `const`, `itemClass` and `minItems`. The last one is restricted, because `minItems` accepts only 0 or 1. It can say "this array may be empty" or "this array has at least one element", and nothing larger.

```php
#[Constrained(description: 'Stops on the route', itemClass: Stop::class, minItems: 1)]
public array $stops;
```

With `Stop` being another structured outputs model class, all three arguments above are sent. The other group, `minimum`, `maximum`, `multipleOf`, `minLength` and `maxLength`, is removed from the sent schema and validated by the SDK against the response.